Claude Tag can stop reading a Slack channel by itself when the channel is quiet or busy. That's part of `automatic`, labeled **Respond automatically**, where Claude reads along and replies if it can help. To keep those replies without Claude dropping off on its own, choose **Always awake**, where the channel offers it:

```json
{"type": "always_awake"}
```

The Claude Tag API (beta, Claude Enterprise only) takes such an object, like `{"type": "mention_only"}`, in the `reply_mode` setting.